# Design note: an organization-wide baseline for the Claude Code sandbox

**Goal.** An administrator wants central control over Claude Code's sandbox, which isolates Bash commands from the filesystem and network on macOS, Linux and WSL2. The tool is managed settings, the configuration an organization deploys, as opposed to the user, project and local files that developers edit.

**Read exceptions.** `sandbox.filesystem.allowRead` re-opens reading inside an area that `sandbox.filesystem.denyRead` blocks or that is hidden by default, and any settings file can contain it. To stop developers' files from adding such exceptions, the baseline includes `sandbox.filesystem.allowManagedReadPathsOnly`. That managed-only key means just the `allowRead` entries from managed settings are honored.

**Network allowlist.** The counterpart for domains is `sandbox.network.allowManagedDomainsOnly`, also managed-only, which locks the allowlist to managed settings. The baseline pairs it with `sandbox.network.strictAllowlist`, so that hosts not on the list are denied and no prompt appears. That second key is valid in user settings as well as managed ones.

**Startup.** `sandbox.failIfUnavailable` makes Claude Code refuse to start if the sandbox fails its startup check, except in an Anthropic-hosted environment. Commands that need to run unsandboxed are named in `sandbox.excludedCommands`. Both keys are permitted in any settings file, so they can appear in developers' files as well as in the baseline.

**Binaries.** Where `socat` is installed outside `PATH`, `sandbox.socatPath` points the sandbox proxy at it, and only managed settings can carry that key. `sandbox.ripgrep` supplies your own ripgrep binary for use inside the sandbox and fits in user or managed settings.